**Why does Claude's threshold compaction need a special header at all? I'd have thought a feature is either in the API or it isn't.**

The Claude API has an in-between stage, and beta headers are how you reach it. A beta header gives access to experimental features and new model capabilities before they become part of the standard API. Threshold compaction is at that stage: it is a beta feature that summarizes older context automatically when a conversation's input tokens reach a threshold you set. To use it on the Messages API, you send the beta header `compact-2026-01-12` together with a `compact_20260112` edit in `context_management.edits`. The header value is specific to this feature, so copy it exactly as written.